# Priority list: which prompt cache cost gaps deserve engineering time

A developer tuning prompt caching on Claude Sonnet 5.5 has limited hours. This list orders Anthropic's measured effects on the Claude API by size. The cache holds a prompt prefix for 5 minutes or 1 hour, and a keep-alive request refreshes a 5-minute entry during a pause.

1. **A mid-conversation switch to 1 hour: large, but paid once.** At just over 100,000 tokens, `max_tokens` at 16 and list prices, the first 1-hour request that added a turn to a 5-minute-cached conversation cost $0.40 USD, where a cache-reading turn cost $0.010 USD. Other models: $2.01 and $0.026 on Claude Fable 5.1, $0.80 and $0.020 on Claude Opus 5.5, $0.10 and $0.005 on Claude Haiku 5.5 at long context prices.
2. **The plain 5-minute setting with long pauses before 10% of turns.** It averaged 54% above the 1-hour setting on the triage job, with runs from 36% to 73%.
3. **Keep-alive requests that fail.** With 6-minute pauses before every turn, 2 timeouts among 39 keep-alive requests let the cache lapse twice. That session wrote 214,000 tokens, against 80,000 to 85,000 in the other runs, and cost 38% more than its 1-hour counterpart. Anthropic left it out of the 6-minute figures.
4. **Adding keep-alive for occasional pauses of 6 to 32 minutes.** It saved 16% on average against the 1-hour setting at 5% of turns paused, and 8% at 10%.
5. **Gaps of a few percent: not clear effects.** Cells hold three sessions, two for the 6-minute figures. With no pauses, keep-alive sends nothing extra and equals the 5-minute setting, yet the two differed by as much as 23% in one run. The 5% gap between durations at 5% of turns paused belongs here.